**I was told there are two kinds of `report.html` in `/claude-api build-eval`. How does reviewing a graded case differ between them?**

The two are the full viewer and the lite report.

In the full viewer, go to the Transcripts tab and click into a case. You get the whole exchange of your Claude app for that case: the system prompt, every tool call and its result, and the model's response. The grade and the judge's reasoning appear alongside.

In the lite report, each per-case row links to that case's trace file, and you read the exchange there. When reviewing a grading pilot this way, open two or three of the trace files.